For one milling operation, a production planner has a routing time and a different figure from recorded jobs. Another operation has only a figure worked out from the part's shape. She needs to know which number should drive the quote and whether the work center can take the load.

Step 10 of the `rfq-to-quote` skill in Anthropic's Claude for Manufacturing plugin applies an hours ladder, a ranked order of sources, to each operation through the `quote-build` skill. The order is routing, then recorded actuals, then geometry-derived, then first principles. Where two sources exist for an operation, the variance between them is shown, so her milling gap stays visible. Setup and run are kept apart. The step also adds capability flags and a load check by work center, which addresses her capacity question.